The Data retention page in the Claude Console (platform.claude.com/settings/privacy) also lets a zero data retention organization on the Claude API turn a Workspace's 30-day retention back off. Two cautions apply. Retention can't be turned off if the Workspace uses customer-managed encryption keys. If a program on the Workspace requires retention, turning retention off removes that program.